**Q: When Claude gives me a weak answer I jump to a bigger model and max out effort at the same time. Is there a smarter way to troubleshoot?**

Yes. Before touching any setting, check that your prompt and attached files gave Claude what it needed to do the job. If they did, change one setting at a time in the model menu, and begin with effort, which signals how hard the current model should work. Changing both together hides the cause, because you can't tell whether the extra effort or the more capable model made the difference. If higher effort still leaves the result short, switch to a more capable model as the next step.